**Does "Building with the Claude API" cover function calling? I searched the topics for that phrase and assumed the course skips it.**

The topic is covered under the names "tool use" and "tool calling". The Claude Academy course "Building with the Claude API" teaches you to integrate Claude's tool use capabilities in order to extend functionality, and it names two forms: custom tools, which you define yourself, and web search. Implementing tool calling is one of the course's main stated outcomes, next to building retrieval-augmented generation pipelines and designing agent systems. You need Python proficiency and an Anthropic API key to take the course, and it is marked as retiring soon.